A procurement manager at a furniture retailer has a forty-page contract for an AI customer-service tool and wants a fixed list of points to examine so that nothing buried in it gets skipped. The vendor-ai-review skill, part of the ai-governance-legal plugin in Anthropic's claude-for-legal GitHub repository, supplies that list. It tells Claude to check 13 core AI-specific terms in every vendor AI agreement: training on our data, confidentiality of inputs, model changes, output ownership/IP, liability for outputs, incident notification, human review rights, use restrictions, audit/auditability, subprocessors/model providers, data residency, term and termination, and stacked-vendor accountability. The manager starts the review by naming the vendor or attaching the contract, in this form:

```
/ai-governance-legal:vendor-ai-review openai-enterprise-agreement.pdf
```

What comes back is a draft for attorney review, not a legal conclusion, so a lawyer still reviews, verifies and decides.